**Q: Splitting my task over multiple LLM calls is basically a free quality upgrade, right?**

It isn't free. Anthropic's December 2024 Claude Cookbook notebook "Basic workflows" covers three multi-LLM patterns, namely prompt chaining, parallelization and routing, and describes all three as trades: you give up cost or latency in return for task performance that may improve. The gain is described as potential, so it isn't promised.

The notebook's Python samples show where the extra calls come from. Its `chain` function makes one call per prompt in sequence, `parallel` makes one call per input, and `route` makes a classification call before the call that produces the answer. These are demonstration samples and not production code.